**When Claude serves only the host company in a shared Slack channel**

A company that sets up Claude in a channel it shares with another company through Slack Connect can restrict Claude to its own people. Claude Tag, Claude's app for Slack, signals this limit in a reply visible only to the person who mentioned it. The reply's opening words identify the case: "This is a shared Slack Connect channel, and here I only act on requests from people in the host organization with a connected Claude account".